A construction company labels each Claude project with a site code. Its developer finds spend that names a project but has no code, and wants a list for the admins to review.

In the Usage and Cost Analytics API (beta reporting, header `analytics-usage-cost-2026-08-24`), these labels are project tags. A row with a project ID and no tag value holds usage in a project that had no value for that tag when the usage occurred. An upgraded project whose tags weren't copied is one example.

To list only rows without a tag value, the developer can filter for usage with no value. Grouping by both project and tag then separates named projects from rows with no project ID.

Timing also matters. If an admin changed a project's tag recently and the report shows the previous value or none, check the report again later.